**`srt-win exec` and exit code 26**

`srt-win exec` watches the process that started it, so that in Anthropic Sandbox Runtime (srt) on Windows (alpha) a sandboxed command does not outlive its session. If that process ends while the command runs, because it is killed or crashes, the command and everything it started are terminated at once. `srt-win exec` then exits 26, which `parseWindowsSandboxError` reports as `session_ended`.